**Q: I'm listing an agent's skills and connected MCP servers in a dashboard. How do I separate our own skills from Anthropic's?**

Check `type` on each entry. In the Managed Agents agent returned by the Claude API's `POST /v1/agents` endpoint (beta, header `anthropic-beta: managed-agents-2026-04-01`), `skills` is an array of resolved skills. `type: "anthropic"` marks an Anthropic-managed skill, and `type: "custom"` marks a user-created one. Both have a `skill_id` and a `version`, and that version is a string, not a number. MCP servers appear in `mcp_servers`, each with `type: "url"`, a `name` and a `url`.

```json
{
  "skills": [
    {"type": "anthropic", "skill_id": "...", "version": "..."},
    {"type": "custom", "skill_id": "...", "version": "..."}
  ],
  "mcp_servers": [{"type": "url", "name": "...", "url": "..."}]
}
```